Two hotel groups that use a guest-messaging assistant will each host their own storage, one on AWS and one on Google Cloud. Both have asked whether they can simply use the region where the rest of their systems run.

The answer depends on two checks that come before the region choice for a customer's own bucket with Enterprise Frontier Safeguards (EFS) on Claude Platform. The vendor sends each customer the material for its cloud.

The group on Amazon S3 receives the supported AWS regions and the check for an AWS organization policy that blocks Anthropic. The group on Google Cloud Storage receives the supported Cloud Storage regions and the organization policies to check.

Timing matters because the region is one of the details that the vendor needs for registration, together with a new bucket name and the customer's account or project identifiers.